The Anthropic SDK's streaming call, written `client.messages.stream()` in Python, is the one to use for a Claude Messages API request with a large `max_tokens` value such as `max_tokens=128000`. For requests of that kind, the SDK requires streaming in order to avoid HTTP timeouts, so `client.messages.create()` is the wrong choice. While the stream is open, its server-sent events keep the HTTP connection alive.

```python
client = anthropic.Anthropic()

with client.messages.stream(
    max_tokens=128000,
    messages=[{"role": "user", "content": "Write a detailed analysis..."}],
    model="claude-opus-5-6",
) as stream:
    message = stream.get_final_message()
```